**Headers for the legacy `usage_report` request**

`Authorization` and `anthropic-version` are the two headers in the example cURL request for the Claude API endpoint `GET /v1/organizations/analytics/usage_report`, the legacy Claude Enterprise token usage report:

```bash
-H 'anthropic-version: 2026-10-21' \
-H "Authorization: Bearer $ANTHROPIC_API_KEY" \
```

The `Authorization` header authenticates the call by presenting the API key as a bearer token, and that key must have the `read:analytics` scope. The `anthropic-version` header is optional on this endpoint and is set to `2026-10-21` in the example. New integrations should use `GET /v1/organizations/analytics/usage` instead.